**The 300-second limit on holding a key**

Three hundred seconds is the longest hold that the Claude Messages API's `computer` toolset allows in the input of a `hold_key` call. That ceiling applies to the numeric `duration` field, which counts seconds. Alongside it sits one other field, the string `text`, which identifies the key or key combination being held. Together the pair makes up the object `ComputerHoldKeyInput`.

```
ComputerHoldKeyInput
  duration: number    maximum: 300
  text: string
```